Diego is building a chat-style front end for an agent session. It has to pass input into the session, show the history when the page reloads, and follow new activity as a stream, without fetching the history over and over.

The Anthropic Python SDK handles all three through the beta resource `client.beta.sessions.events`, which works with the events of a Managed Agents session.

```python
sent = client.beta.sessions.events.send(session_id, **params)
history = client.beta.sessions.events.list(session_id, **params)
live = client.beta.sessions.events.stream(session_id, **params)
```

`client` is the SDK client, and `params` holds each call's request parameters. `send` and `list` share the path `/v1/sessions/{session_id}/events`: `send` POSTs to it and returns `BetaManagedAgentsSendSessionEvents`, and `list` GETs it and returns `SyncPageCursor[BetaManagedAgentsSessionEvent]`. `stream` uses GET `/v1/sessions/{session_id}/events/stream` and returns `BetaManagedAgentsStreamSessionEvents`.